**Comparison: termination review and wage/hour Q&A in Claude for Legal's employment plugin**

Anthropic's claude-for-legal repository includes the Employment Counsel Plugin, named `employment-legal`, for in-house employment law work. Its README attaches a specific limit to two of the plugin's skills, and in each case the limit leaves part of the work to people.

| | Termination review | Wage/hour Q&A |
|---|---|---|
| Command | `/employment-legal:termination-review` | `/employment-legal:wage-hour-qa [question]` |
| Purpose | Reviews a termination and detects high-risk flags | Answers wage/hour or general employment questions with jurisdiction awareness |
| How the README describes its behavior | A checklist that catches the thing everyone forgot | Cites the rule |
| What stays with people | The conversation with HR and the manager | Close calls, which are flagged for human review |

On termination review the README is emphatic: the skill is "NOT a replacement for the conversation with HR and the manager." Counsel who run it still need to have that discussion. The skill's role is that of a checklist.

Wage/hour Q&A has a different boundary. It supplies the rule with a citation, but where the call is close it flags the matter for a person to review. The README adds a short warning beside this point: "Classification decisions have consequences."

Behind both limits is a plugin organized around location. The README calls jurisdiction awareness "the whole point" and gives final pay as its example. For an employee in California, final pay is due on the last day. For one in New York, the deadline is the next regular payday.

According to the README, all of the plugin's outputs are drafts for attorney review. The plugin reads the documents, finds the issues and drafts the memo, and a lawyer reviews, verifies and decides.